**Q: Claude Opus 4.8 takes system messages mid-conversation, so I figure it also supports the cache-friendly effort switch. Correct?**

That doesn't follow, since the two features have different model lists. The Claude API's cache-preserving effort change is a system message in `messages[]` carrying `output_config.effort`, behind the beta header `mid-conversation-output-config-2026-07-01`. These models support it:

- Claude Fable 5.1 and Fable 5.2
- Claude Mythos 5.1 and Mythos 5.2
- Claude Opus 5, Opus 5.5 and Opus 5.6
- Claude Sonnet 5.5 and Sonnet 5.6
- Claude Haiku 5.5, only with thinking on

Claude Opus 4.8, Claude Fable 5 and Claude Mythos 5 accept plain mid-conversation system messages but are absent from this list. For those, pin the effort setting per route rather than varying it per request.